**Q: Opened a PR, no Claude review, no check run. Why?**

With an automatic trigger, Code Review for Claude Code (Team and Enterprise plans) should show a check run named **Claude Code Review** within a few minutes. If none appears, check four things:

1. Confirm that the repository is listed and enabled in your admin settings.
2. Look at the review trigger. If it is set to Manual, a review starts only when someone comments "@claude review" on the PR.
3. Make sure the PR isn't a draft, because Code Review doesn't run on draft PRs.
4. Verify in your GitHub organization's settings that the Claude GitHub App still has access to the repository.